**Advisors for a Claude Opus 5 executor**

Claude Opus 5, when it is the executor in a request that uses the advisor tool (beta), accepts several different advisor models. Claude Opus 5 itself and Claude Fable 5.1 are two of them. Neither carries over to a Claude Fable 5.2 executor, which returns a 400 error for both. After the executor changes to Claude Fable 5.2, the choice narrows to Claude Fable 5.2 or Claude Mythos 5.2 as advisor.